**What's `thinking.block_binding`? I'm told our filtering proxy has to pass it before we upgrade self-hosted Claude Managed Agents from 0.16.0.**

It's a request field that your proxy needs to let through on calls to the Claude API. After an upgrade from 0.16.0 or earlier, model calls from the new release can fail when a proxy filters Claude API requests. Such a proxy must allow two things: the `thinking.block_binding` field and the `anthropic-beta` header. Ask the proxy's owners for both in the same change.

If the proxy can't be changed to allow them, there is a fallback: turn off earlier thinking in your self-hosted deployment. Check the same proxy for one more behavior while you're there, because adding `cache_control` to model calls can also make them fail.